**Forks don't nest in Claude Code**

A fork in Claude Code is a subagent that inherits the whole conversation so far, including its system prompt, tools, model, and message history. One thing it can't do is spawn further forks. Although it resembles its parent conversation in those other respects, the ability to fork stops at this level, so there is no chain in which a fork creates another fork of itself.